**Q: In our pipeline the first agent gets authorized and then hands work to others. The downstream agents can just trust that, can't they?**

They shouldn't. Anthropic's "Zero Trust for AI Agents" guide says multi-agent systems require explicit trust boundaries. Before accepting a delegated task, an agent should verify the identity and authorization of the agent handing it over. Authorization checks belong at each step of a multi-agent workflow, rather than trusting that the initiating agent had appropriate permissions.

The guide adds a monitoring recommendation: where possible, log all inter-agent communications and flag unusual delegation patterns for review. This advice is part of Phase 6 of the guide's agent implementation workflow, which covers protecting agent credentials.